A network engineer at a shipyard is preparing workstations for Claude Desktop on third-party (3P), the standard app plus a managed configuration for third-party inference. The workshop network blocks most outside hosts, and every machine runs a security agent that decides which programs may start.

Each condition needs attention during installation. For devices that can't reach `downloads.claude.ai`, Claude Desktop on 3P has an offline installation path, so he tests whether the workstations reach that host and plans an offline installation for those that don't. On managed Windows devices, the offline installer is an alternative to deploying the `.msix` package.

The security agent is the second item. On devices that run binary-authorization or EDR (endpoint detection and response) software, there are Claude Desktop programs that need to be allowed, so he adds that step to the rollout plan.